**Q: How can I tell who owns a plugin versus who made it, looking at the object the Claude Plugins API returns?**

Two separate fields cover this in the Plugins API (Claude Enterprise organizations only). `owner` says whose it is: `type: "organization"` means it lives in a plugin marketplace the organization owns, and `type: "user"` means it lives in one member's personal plugin marketplace, with that member's User ID in `user_id`.

`created_by` records the creator. It can be a user actor, or an Admin API key shown as `type: "api_actor"` with the key's ID in `api_key_id`, the same form the Compliance API activity feed uses. It is null when no creator is recorded.